**Q: Okay, I get that complicated dates might trip Claude up. But surely something as easy as "set a reminder for 24 hours from now" works without any tools?**

It still fails, for two reasons. First, "24 hours from now" only has a meaning relative to the current time, and Claude without tools might know today's date but not the exact time. Second, even if Claude calculated the right moment, it would have no mechanism for creating the reminder. Claude Academy's course "Claude with Google Cloud's Vertex AI" uses this very request to show Claude's general limitations, with no specific model version named, and solves both problems with custom tools that you build and give to Claude.